**Q: We're still on `claude-opus-4-8` and figured Resumable Messages needs a version 5 model. Do we have to migrate first?**

You don't. `claude-opus-4-8` is a supported model for Resumable Messages, which is in beta. The supported models in the Opus, Sonnet and Haiku families are:

- **Opus:** `claude-opus-5-6`, `claude-opus-5-5`, `claude-opus-5`, `claude-opus-4-8`
- **Sonnet:** `claude-sonnet-5-6`, `claude-sonnet-5-5`, `claude-sonnet-5`
- **Haiku:** `claude-haiku-5-5`

That makes `claude-opus-4-8` the only version 4 model on the list, and `claude-haiku-5-5` the only Haiku model. Several Fable and Mythos models are supported too. The beta header is `resumption-2026-10-08`.